Someone who needs to analyze a collection of videos, search through it, or pull structured data out of it can find a plugin for that purpose in the Claude marketplace. The plugin relies on a video understanding platform of the same name, and both are called Cloudglue. Aviary Inc. is the company that made this plugin.